The social-content-engine skill in Anthropic's Small Business plugin holds that "A calendar that is all promotion stops working," so it aims for a rough theme mix across posts. The shares are 40% useful (teaches something), 30% proof (real work, real customers), 20% offer (the actual ask) and 10% people (who the owner is). According to the skill, proof rows are the ones owners underuse and the ones that perform, and it has Claude ask for job photos.